A developer of a spreadsheet analysis add-on has no marketing site yet, and the colleague who controls DNS is away. He wants to open his app to customers, who link their organizations and get billed for Claude usage, and he assumes he must wait for a homepage and a DNS record. His employer is invoiced by Anthropic for API usage.

He doesn't have to wait. Linked billing, a beta feature of Claude Platform OAuth, usually asks you to prove your app's domain before publishing. That step falls away under invoiced billing, where Anthropic invoices the organization and it buys no prepaid credits. Such an organization proves no domain, and its app can be published with no homepage. He does need client authentication set up first. Then he clicks **Publish app** in the Claude Console and **Publish app** in the dialog box.